A Claude Platform key whose value starts with `sk-ant-admin...` is a Console Admin API key, used to authenticate to the Admin API for managing organization members, workspaces, invites and API keys. Members without the admin role cannot provision one. When sending it, a client may choose the `authorization: Bearer` header or the `x-api-key` header, because both are accepted.